An integration test for a translation agency's drafting tool forces a decline, lets the backup model answer, then asserts that turn two skips the original model. The test passes in some setups and never passes in others.

The behavior under test is sticky routing, which Claude API server-side fallback (beta header `server-side-fallback-2026-07-01`) uses to send a conversation's later requests straight to the fallback model that answered. Three kinds of requests don't get it. Under zero data retention (ZDR), nothing is recorded for it. The same holds with customer-managed encryption keys. A request that continues a message thread never starts or uses sticky routing. The test should be skipped in those three setups. Elsewhere the assertion is still fragile, because the routing is best effort and the requested model can run again at any time.